A finance analyst is asked whether last quarter's outbound campaign produced revenue, and he knows that sales and finance may disagree on what counts as an influenced deal. The `roi-attribution` skill in the Common Room plugin begins with that problem: it first agrees his definitions of pipeline, won and "touched."

Only then does it count Salesforce outcomes and attribute them to rep activity, by account or by contact. According to the plugin's README, it labels correlation honestly. It can also save the attributed accounts as a segment.

He triggers it with a question such as "did the [play] lead to pipeline" or "How much closed-won have we had since [date]." The skill needs Salesforce opportunities mapped into Common Room.